Team and Enterprise were the plans that had the code-built animated explainer beta, Claude Motion, when Anthropic announced it on October 8, 2026. Paid plans, as of the same date, had the beta for dashboards that update as data changes, which Anthropic named Claude Dashboards. The two features were announced together but listed with separate plan conditions.